**Q: We've got an agreement for an AI-powered service that never mentions AI anywhere. How would claude-for-legal's vendor review treat that?**

The vendor-ai-review skill in the ai-governance-legal plugin of Anthropic's claude-for-legal repository has a scripted finding for an agreement with no AI terms at all. It tells Claude to report:

> "There are no AI-specific terms in this agreement. The vendor is providing an AI-powered service under general service terms — which means we have no contractual protection on the highest-risk AI governance items (training, liability, model changes). This is a 🔴 for any Elevated or High tier use case."

Elevated and High are two of the three use case tiers, alongside Standard. The 🔴 rating means Critical, under which deployment should not proceed without resolution.